Building practical skills by hand-coding meaningful logic is the stated goal behind Anthropic's learning-output-style plugin. Its README rests that goal on the claim that doing teaches more effectively than passively observing. It sums up the change it says the plugin makes to working with Claude in two phrases, moving from "watch and learn" to "build and understand."